`ClaudeAgentOptions` configures a `query()` session in the Python Claude Agent SDK. For monitoring todos, a working setup passes three values: `max_turns=15` caps the session's turns, `permission_mode="acceptEdits"` auto-approves file edits, and `env` sets `CLAUDE_CODE_ENABLE_TODO_TOOLS` to `"1"`. That variable keeps the Task tools (`TaskCreate`, `TaskGet`, `TaskUpdate`, `TaskList`) on models where Claude Code otherwise doesn't provide them. In Python, `env` is merged on top of the inherited environment.

```python
from claude_agent_sdk import ClaudeAgentOptions

options = ClaudeAgentOptions(max_turns=15, permission_mode="acceptEdits", env={"CLAUDE_CODE_ENABLE_TODO_TOOLS": "1"})
```